A technical writer at an events agency is preparing an internal reference for planners who use Claude with their event platform. He notices that many tool names share one ending and decides to collect that family in a single list.

In the RainFocus connector for Claude, nine tools have names ending in `_load`, and all nine begin with `get_`:

```
get_account_load
get_attendee_load
get_attribute_load
get_attributevalue_load
get_booth_load
get_exhibitor_load
get_meeting_load
get_room_load
get_session_load
```

The middle word differs in each: account, attendee, attribute, attributevalue, booth, exhibitor, meeting, room and session. The name `get_attributevalue_load` is written in lowercase, with no underscore between "attribute" and "value". These nine are part of the 21 `get_` tools that the connector's Claude marketplace listing shows, alongside three `post_` tools.